**New Owner here. Where exactly do I click to set the model our whole Claude organization starts on, and what are my choices?**

On an Enterprise plan, go to Organization settings > Models and open the model dropdown under Default model. You have two options:

- "Use Anthropic's recommended default" follows Anthropic's recommended model and updates automatically when new models are released.
- "Choose a specific model" lets you pick one model from a list. You can only select models that are enabled under Model access, which is on the same page.

Finish by clicking "Save changes." The organization default applies to every member, though a custom role's own default model takes precedence for members assigned to that role.